Rafael runs a content pipeline in which a coordinating agent spawns a fact-checker and an editor. He gave the team access to a stronger model for difficult questions and told the fact-checker in its instructions to ask that model when unsure. The logs show consultations from the coordinator only.

That matches how Claude Managed Agents (beta header `managed-agents-2026-04-01`) works. The stronger model is an advisor, declared as `{"type": "advisor", "model": ...}` in the coordinator's `multiagent.agents` array next to the specialists. Although the entries share one array, only the primary thread, which here is the coordinator, consults the advisor. The specialists that it spawns run without an advisor of their own. Rafael should remove the instruction from the fact-checker and tell the coordinator when to consult. The platform puts the conversation so far in front of the advisor model when the coordinator calls its `advisor` tool.